**`connection_status`: null or unrecognized means unknown**

`connection_status` is a value that code or an agent reads when it checks a customer's link in Linked billing, part of Claude Platform OAuth (a Beta Service, where parameters and behavior can change). Two cases are to be treated as unknown: `connection_status` is `null`, or its `type` is one that the code doesn't recognize. In those cases the code records the customer's status as unknown and doesn't conclude that the customer is linked or unlinked.